**Is auto-recovery allowed in an SDK wrapper? I'd like callers never to think about thinking-block errors.**

Recover if you like, but leave a trace. The Claude API returns a preserved-thinking 400 when the history before a replayed `thinking` block was edited. A library, proxy or gateway may catch that error, strip the thinking and retry on the caller's behalf, and when it does, it should log that it did so. Hiding the 400 takes away the caller's signal that an edit exists, while the earlier reasoning is lost without anyone noticing. The edit behind the error still needs to be found and fixed, and your log entry tells the calling team that there is something to look for.